Keeping the SDK's default timeouts and connection limits while sending Claude API traffic through a proxy depends on which HTTP client object the Anthropic Python SDK receives. Constructing an `httpx2.Client` directly is the wrong choice, and anything from the separate `httpx` package is ruled out entirely. The SDK ships its own classes that preserve those defaults: async code supplies `DefaultAsyncHttpxClient` as the `http_client` argument, and sync code supplies `DefaultHttpxClient`, as in `Anthropic(http_client=DefaultHttpxClient(proxy="http://my.test.proxy.example.com"))`.